Setting up a pet-grooming salon's booking agent, a developer points it at the scheduling vendor's connection-test endpoint, which replies with every request header it received. The real API key then appears in the agent's output, even though the key was stored safely.

This is the known limit of vaults in Claude Managed Agents (beta). For an environment variable credential, code in the sandbox holds only a placeholder, and Managed Agents inserts the real secret only into outgoing HTTPS requests bound for hosts the credential allows. That keeps the value out of the model's direct reach on the way out. Responses, however, come back to the sandbox unredacted, so a service that returns the secret hands it over. The developer should keep hosts that echo request headers off the credential's `limited` networking list. Environment variable credentials are not available with self-hosted sandboxes.